**Where do I tell Pinecone which cloud and region to use? I'm following the Claude Cookbook RAG example and assumed that goes in the client constructor.**

In the February 2024 Python notebook on retrieval-augmented generation (RAG) with Pinecone, the client receives only the API key. The cloud provider and region belong to a separate index specification, built with `ServerlessSpec`:

```python
from pinecone import Pinecone

pc = Pinecone(api_key=PINECONE_API_KEY)

from pinecone import ServerlessSpec

spec = ServerlessSpec(cloud="aws", region="us-west-2")
```

`PINECONE_API_KEY` holds your free Pinecone key. The `spec` object defines where the index is deployed, which in this example is the `aws` cloud in region `us-west-2`. It takes effect later, when the notebook passes it to `pc.create_index` as `spec=spec`.